**What "primary thread" refers to**

The term primary thread names the session-level event stream in Claude Managed Agents (beta). The agent that the session runs reports its activity there. It is not the only thread a session can have. More session threads, each a context-isolated event stream for one agent, are spawned at runtime when that agent delegates work. A workflow run, in which the server executes a program that runs many agents in the background, creates threads too.